**Glossary: output controls in the Claude Messages API**

**`tool_choice`.** The request parameter that decides whether the model calls a tool. Its type is one of the four values below.

**`auto`.** The type you get by default. The model determines whether a call is needed.

**`none`.** The type that prevents tool calls.

**`any` and `tool`.** The forcing types. The first requires a call to some provided tool, and the second requires a call to the tool you name. Models that don't accept forced calls, such as Claude Opus 5.6 and Claude Sonnet 5.6, answer either one with a 400 error.

**Parallel tool use.** The default behavior in which a model such as Claude Sonnet 5.6 might call several tools in one response. That response carries several `tool_use` blocks, and your next `user` message owes a `tool_result` to every one of them.

**`disable_parallel_tool_use`.** The switch that turns parallel calls off. It lives inside `tool_choice`. Paired with `auto`, it caps each response at one tool call:

```json
{
  "tool_choice": { "type": "auto", "disable_parallel_tool_use": true }
}
```

**Structured outputs.** The feature for getting a response that follows a JSON schema.

**`output_config.format`.** The place where that schema is sent:

```json
{
  "output_config": {
    "format": {
      "type": "json_schema",
      "schema": {
        "type": "object",
        "properties": { "city": { "type": "string" } },
        "required": ["city"],
        "additionalProperties": false
      }
    }
  }
}
```

**`end_turn`.** The `stop_reason` under which structured output is read from the response's last `text` block. Any other stop reason can leave the JSON absent or unfinished.